**`compensation-benchmarking`, `org-planning` and `people-analytics`**

These are three of the skills in Anthropic's HR Plugin, where a skill is domain knowledge that Claude uses automatically when relevant. `compensation-benchmarking` benchmarks base, equity and total compensation against market data. `org-planning` covers headcount planning, org design and team structure optimization. `people-analytics` analyzes workforce data such as attrition trends, engagement signals and diversity metrics.